The 3-statement-model skill in Anthropic's anthropics/financial-services repository applies two reasonability tests to Net Margin. When Net Margin is below 0%, the skill raises a FLAG for net losses, with the qualification that these may be acceptable in a growth phase. When Net Margin is greater than Gross Margin, the skill raises an ERROR, treating the result as a formula issue. The two cases therefore carry different labels and different explanations.